# Troubleshooting: Claude Tag cites a page but can't open it

**Symptom.** In a Slack channel, Claude answers a question and cites a web page. Asked to open that same link, it reports that it can't.

**Cause.** Searching and opening are separate operations in Claude Tag. Web search is Anthropic's built-in search tool, and it runs on Anthropic's servers instead of in the channel's sandbox. No allow layer applies to it, so it works without a domain entry, a connector, or an environment setting. The search returns content from the pages it matches, and Claude reads and cites that content. Fetching the URL from the sandbox is a network request, which succeeds only if the host is allowed.

**Fix.** Allow the hosts that serve the pages. In an Anthropic-hosted environment (an environment is the sandboxed compute configuration the channel's sessions use), pages opened with Claude's built-in fetch tool follow the environment's network access setting. A message reading "blocked by the network egress proxy" comes from that tool, and a domain entry doesn't clear it. An admin should do the following:

- Create an organization-shared environment with a more permissive network access level that allows the hosts.
- Copy the setup script, environment variables, and anything else the work still needs from the current environment, because a session uses only one environment.
- Select the new environment on the workspace's or channel's page under **Advanced > Sessions > Environment**.
- Retry in a new thread.

**If nothing changes.** Find out whether Claude has channel-only access there. In such places, a Slack Connect channel for example, the environment set on a scope is not applied.